# Troubleshooting: Claude plugin directory validation shows one error and no report

**Symptom.** You select **Validate** in the developer portal's plugin submission form at claude.ai/directory/manage, and the form shows a single error with no list of findings. A problem with the repository stopped validation before it could produce a report.

## Couldn’t validate that repository

Three different checks share this message, and the message doesn't identify which one failed. Go through all three.

1. **File and folder names.** Each name must be valid on Windows and on macOS. Look for a colon, a trailing dot or space, a Windows device name such as `con.md` or `prn`, and pairs of names that differ only by capitalization.
2. **The plugin path.** Each folder on the way to the plugin may use letters, digits, dots, hyphens, and underscores only. Also compare the path you entered in the form with the repository, because the capitalization has to match.
3. **`.gitattributes` files.** No `.gitattributes` file anywhere in the repository may contain `export-ignore` or `export-subst`. The `filter` attribute, which includes Git LFS, and other attributes that rewrite file contents must be absent from `.gitattributes` files at the repository root, above the plugin folder, and inside it. The plugin folder is the one containing `.claude-plugin/plugin.json`.

## Repository too large to validate

This error means a size limit was crossed. The repository has to meet all of these conditions:

* Under 50 MiB as GitHub archives it
* Under 256 MiB unpacked
* Fewer than 10,000 files and folders
* Every file in the plugin folder under 5 MiB

Passing these limits lets validation run, but tighter file limits on the plugin folder can still hold a version for an Anthropic reviewer.